**I figured Anthropic notices the moment I disable our KMS key, whether or not anything is running. Is that how the failure webhook works?**

No, it's driven by traffic. Anthropic sees your key management service (KMS) refuse a customer-managed encryption key only when a request uses that key. For `external_key.failed`, part of the beta organization webhooks on the Claude API, that gives three cases:

- **About one Messages API request a minute in each workspace that uses the key:** the event usually arrives within 30 minutes of the key being disabled or Anthropic's access being removed.
- **Less traffic:** it takes longer.
- **No requests using the key:** it might not arrive.

Requests might still be succeeding when the event reaches you, so working calls at that moment don't make it a false alarm.